**Branching from an earlier message in the Python Agent SDK**

To go back to an earlier point in a conversation and branch from there, a Python Agent SDK app needs the session ID and the UUID of the last message to keep. The session ID goes in `resume`, and `fork_session=True` is usually added so the branch gets a new session ID. The UUID goes in `resume_session_at`, available on `ClaudeAgentOptions` from SDK 0.2.137. The named message is itself loaded, and everything after it is not.

```python
branch = ClaudeAgentOptions(
    resume=old_session,
    fork_session=True,
    resume_session_at=last_message_to_keep,
)
```